# From launch to meeting: where a Zoom Meeting SDK Windows app can fail

This sequence traces a Windows app through four stages, using the causes and fixes in the Zoom plugin's Meeting SDK Windows reference (Anthropic's knowledge-work-plugins repository).

**Stage 1: launch.** The message "sdk.dll not found" shows that the SDK DLLs are missing from the output directory. A Visual Studio Post-Build Event copies them there:

```cmd
xcopy /Y /D "$(SolutionDir)SDK\$(PlatformTarget)\bin\*.*" "$(OutDir)"
```

**Stage 2: initialization.** If `InitSDK` returns `SDKERR_INTERNAL_ERROR`, either DLLs are missing or the initialization parameters are invalid. All SDK DLLs belong in the directory of the .exe, the `InitParam` values must be valid, and `strWebDomain` must be "https://zoom.us".

**Stage 3: authentication.** `SDKAuth` authenticates with a JWT token, and `AUTHRET_JWTTOKENWRONG` means that the token is invalid. The token must be generated correctly with the SDK Key and Secret, its expiration times (`iat` and `exp`) need checking, and its meeting number must match the one in the join request.

**Stage 4: joining.** `SDKERR_INVALID_PARAMETER` from `Join` points to invalid join parameters. The meeting number must be a correct `UINT64`, the password must be valid, and `userName` must not be empty. Strings must also be converted to `wchar_t*` correctly:

```cpp
std::wstring userName = L"Bot User";
params.userName = userName.c_str();
```

**Tracking the meeting.** The `MeetingStatus` type names eight states: `MEETING_STATUS_IDLE` (no meeting), `MEETING_STATUS_CONNECTING`, `MEETING_STATUS_WAITINGFORHOST`, `MEETING_STATUS_INMEETING`, `MEETING_STATUS_RECONNECTING`, `MEETING_STATUS_DISCONNECTING`, `MEETING_STATUS_ENDED` and `MEETING_STATUS_FAILED`.